## Pre-launch checklist: first self-hosted session with a memory store

Tick these off before a Claude Managed Agents session with an attached memory store reaches your self-hosted worker. They assume the SDK's `EnvironmentWorker` in Python, TypeScript or Go.

**Operating system**
- [ ] The host is POSIX, meaning Linux or macOS. Nothing else is supported.
- [ ] The filesystem is case-sensitive (recommended).

**Directories**
- [ ] `sudo mkdir -p /mnt/memory && sudo chown "$USER" /mnt/memory` has run ahead of the worker. For per-session containers, the image has a writable `/mnt/memory`.
- [ ] No per-store folder was made by hand. The worker adds one at session start and removes it at session end, and it refuses a work item whose path already exists.

**Credential**
- [ ] The worker can reach the work item's `secret`, the per-session credential that authenticates memory downloads. `handle_item()` looks in `ANTHROPIC_WORK_SECRET` unless you supply `work_secret=` (Python), `workSecret` (TypeScript) or `WorkSecret` (Go).
- [ ] If `ant beta:worker poll --on-work` launches your sandboxes, the spawn script sets that variable itself, because the CLI doesn't. The script runs once per claimed item and reads the item's JSON from stdin:

```bash
ANTHROPIC_WORK_SECRET="$(jq -r '.secret // empty')"
export ANTHROPIC_WORK_SECRET
```

- [ ] The secret is never logged and goes only to the sandbox serving that session.

**Shutdown**
- [ ] Your code handles SIGTERM and SIGINT, as the worker installs no handlers of its own. TypeScript aborts the `signal`, Go cancels the context, and Python cancels the task running `run()` or `handle_item()`.